"Low effort passed, but medium might score differently. Shouldn't we test it too?" The question comes from an engineer cutting Claude API costs for a tool that tags warehouse inventory photos and descriptions. She has noticed that eval scores do not always rise steadily with effort.

In an eval-driven cost search over Claude model tiers (rows) and effort levels (columns), a passing cell becomes the incumbent and the rest of its row is dropped. That drop needs no assumption about quality. Every higher-effort cell to the right costs more than the cell that passed. If medium clears the quality floor, it is a costlier pass; if it misses, it is a fail. Neither outcome beats the incumbent on cost. The rule therefore holds even when quality is non-monotonic in effort, and she can spend her next run on the tier below.